**Organization settings > Claude Ship** is where an Owner sets a repository's monthly spend limit for Claude Code Review or PR Steward. The steps are:

1. Click **Edit** beside the repository.
2. In the **Monthly spend limit** row, click **Add limit** or **Change**.
3. Enter an amount in the **Code review** or **Steward** field.
4. Click **Save**.

The amount is in US dollars at list price, before discounts.